A technical writer has built a Claude Code plugin with a knowledge skill, a slash command and an autonomous agent, and is unsure what to type to exercise each one. The `/plugin-dev:create-plugin` workflow, part of Anthropic's plugin-dev plugin, recommends a different test for each kind of component in Phase 7.

For skills, the writer asks questions that use the trigger phrases from the skill descriptions, and watches whether the skill loads. For user-invoked skills, which are slash commands, the writer runs the command directly and varies the arguments:

```
/plugin-name:skill-name
```

Here `plugin-name` and `skill-name` stand for the real names. For agents, the writer creates scenarios that match the agent's examples and checks that the agent triggers. Each method follows the way the component is meant to be set off in use.